A detective-podcast research tool on Claude Fable 5.2 is choosing where to host its model calls. The team wants another model to step in automatically when a request is declined, and needs to know where that is possible.

The feature is refusal fallbacks (beta), and opting in by default is recommended for Claude Fable 5.2. A Messages API call needs one extra header and one extra field:

```bash
curl -s https://api.anthropic.com/v1/messages \
  -H "Content-Type: application/json" \
  -H "x-api-key: $ANTHROPIC_API_KEY" \
  -H "anthropic-version: 2026-10-21" \
  -H "anthropic-beta: server-side-fallback-2026-07-01" \
  -d '{
    "model": "claude-fable-5-2",
    "max_tokens": 16000,
    "fallbacks": [{"model": "claude-opus-4-8"}],
    "messages": [{"role": "user", "content": "Hello"}]
  }'
```

Hosting matters. The `fallbacks` parameter is unavailable on Amazon Bedrock, Vertex AI and Microsoft Foundry, and Anthropic's docs don't list it for Claude Platform on AWS. The Batches API rejects it.